However easy a task looks, an executor model can be told to consult its advisor before it first changes anything. The first write_file, edit_file, or state-changing bash call then needs an advisor call in that turn or an earlier one, even for a one-line edit, while ls, cat, grep and find count as read-only orientation. Difficulty plays no part; the consult is a checkpoint. Anthropic labels this instruction the Hard rule and uses identical text in its Haiku coding block and Opus checkpoint block for the advisor tool (beta).